Before writing recovery logic for a recipe-to-grocery-list converter that returns structured output, its developer checks what the SDK already handles when a stored conversation disappears.

For message threads (beta header `message-threads-2026-08-12`), the SDK thread helper reacts to a `thread_not_found` error by sending the replay itself, once. The replay is a new create request with the full conversation, and the helper leaves out the `cache_control` breakpoints of earlier turns.

One case still needs attention. On models later than Claude 5.5, a response that doesn't match the schema can stop with `schema_enforcement_failed`. Such a response belongs outside any replay, yet the helper can keep it and include it. After that stop reason, the converter shouldn't run the response's tool calls or continue the thread. If the helper's params end with that `assistant` message, the developer removes it from `messages` before creating the new thread.